Claude Platform on AWS, which Anthropic operates and customers reach through an AWS account, serves its API at the endpoints the first-party Claude API already uses. A request sent to it differs in three places only. It goes to a different base URL, it authenticates by a different method, and it carries an `anthropic-workspace-id` header identifying the workspace that the request is meant for. That header is required on inference and resource requests.